**Q: I dropped Claude Sonnet 5 to low effort, and now it does exactly what I typed and nothing extra. Is that intended?**

Yes. Claude Sonnet 5 respects effort levels strictly, especially at the low end. Effort is the parameter that trades intelligence against token spend, and at `low` and `medium` the model scopes its work to what was asked rather than going beyond the request.

That behavior is good for latency and cost. The downside appears on moderately complex tasks at `low`, where there is some risk of under-thinking. If you notice shallow reasoning on complex problems, raise effort to `high`, which is the Claude Sonnet 5 default, or to `xhigh`.